Darnell maintains a support bot that accepts customer screenshots and uploads them to the Claude API. He wants each one gone after about a day, and he was planning to write a nightly cleanup job.

The Upload File endpoint, `POST /v1/files`, can handle this at upload time. Its optional form-data parameter `expires_in_seconds` counts seconds from upload until the file expires, after which the bytes are permanently unavailable. Allowed values run from 3600 (one hour) to 7776000 (ninety days). For one day, Darnell sends 86400:

```bash
curl https://api.anthropic.com/v1/files \
    -H 'Content-Type: multipart/form-data' \
    -H 'anthropic-version: 2026-10-21' \
    -H "Authorization: Bearer $ANTHROPIC_API_KEY" \
    -F 'file=@/path/to/file' \
    -F 'expires_in_seconds=86400'
```

Because expiry is permanent, he keeps his own copy of any screenshot he might need later.